**Project setup for the TypeScript MCP client**

The TypeScript Model Context Protocol (MCP) client tutorial, written for TypeScript MCP SDK 2.0.0 or higher, starts in a new directory with `npm init -y`. One install command adds the runtime dependencies, a second adds the development dependencies, and `index.ts` is created as the source file. On macOS or Linux the sequence is:

```bash
mkdir mcp-client-typescript
cd mcp-client-typescript
npm init -y
npm install @anthropic-ai/sdk @modelcontextprotocol/client dotenv
npm install -D @types/node typescript
touch index.ts
```

Windows PowerShell users create the source file with `new-item index.ts` in place of `touch`.